# Worked Example: A Late Joiner Sees No Video (Zoom Video SDK for Web)

A developer builds a custom video app with the Zoom Video SDK for Web, Zoom's JavaScript library for browser video sessions. Two people are already in a session with cameras on. A third person joins and sees neither of them. The Zoom plugin's `video-sdk/web` skill, in Anthropic's knowledge-work-plugins repository, gives the guidance needed to work through the case.

**First check: the mid-session join.** Videos of participants who were present before a user arrived do not render automatically. The app has to iterate over `getAllUser()` manually and call `attachVideo()`. The developer's code had no such loop, so the developer adds one.

**Second check: the rendering call.** The code also used `renderVideo()`, which is deprecated. Its replacement is `attachVideo()`. That method returns a VideoPlayer element, and the app is responsible for appending the element to the DOM, the page's element tree.

**Third check: the listeners.** Because the SDK is event-driven, rendering participant video requires listening for events. The developer confirms that the app listens for the three key events, which are `user-added`, `user-removed` and `peer-video-state-change`.

**A follow-up on resolution.** With video now visible, the developer wants HD. Video at 720p or 1080p requires SharedArrayBuffer, and that in turn needs COOP/COEP headers on the server. This call checks for support:

```js
stream.isSupportHDVideo()
```

Here `stream` is the session's stream object, the one obtained through `getMediaStream()`.